# How to finish a paused turn across Message Batches

Resumable Messages, a beta feature of the Claude API, lets a turn that stopped before Claude finished be continued with a resumption token. Inside a Message Batch, pausing happens per request: one request can pause partway through its turn, while the batch itself never pauses. You pick the turn up in a later batch.

1. **Opt in.** Create every batch with the `resumption-2026-10-08` beta header, or call the beta batch methods if you use an SDK. For each request you may want to continue, add this field to its `params`:

   ```json
   "resumption": {"type": "enabled"}
   ```

2. **Inspect the results.** After the batch ends, go through the results marked `succeeded`. Read `stop_details` on each message. When it contains `resumption` with a `type` of `available`, that request paused, and its token is in `token`.

3. **Build the follow-up request.** Pass the token back in the `resumption` field:

   ```json
   "resumption": { "type": "enabled", "token": "Er0BCkYIBxgC..." }
   ```

   Claude needs what it already wrote, so close the request with a single `assistant` message containing the `content` blocks from all responses of the turn so far. Omit that message when no block has been completed. Leave streaming off, since batches have no streaming support.

4. **Submit promptly.** The token lives for 24 hours, counted from the moment its response completed. That moment comes before the end of the batch, so little time may remain. Validity matters only when the new batch is created.

5. **Loop.** Check the new results the same way and resend until the turn ends.